A quality assurance manager sees developers benefiting from an AI coding tool and asks whether companies intend to bring it to testing, operations and earlier product work too.

Money Forward stated such a plan in Anthropic's Claude Code case study. The Japanese financial software company said it planned to extend Claude Code across the full software development lifecycle. The range it named ran from product discovery and test generation to SRE (site reliability engineering) operations and multilingual code explanations. Those explanations were meant for its distributed teams in Japan, India and Vietnam.

These items appear in the case study as plans for the future, so the manager should cite them that way. The uses the case study reports as already in place include full feature implementations, large-scale refactoring, PR review automation and automated onboarding.